**Q: I present our revenue model to execs, and their eyes glaze over at rows of numbers. Can Claude make the trends visible inside the workbook?**

Yes. Ask Claude to add sparklines (small charts inside cells) or to embed charts next to key metrics, so people see the trends without scanning rows. In Claude Academy's inherited-spreadsheet example, Claude added a "Trend" column with three kinds. Line sparklines for customer counts showed Q4 spikes and Q1 dips. Column sparklines for revenue showed seasonality through bar height. Line sparklines with high/low markers on margins identified the best and worst quarters. Claude also added a "vs Q1'24" column for growth from that baseline quarter, showing total customers at +100% and revenue at +96%.